To keep a conversation summary in Claude's prompt cache, mark the block that carries it. In the Messages API, the summary from threshold compaction (automatic summarization at a token trigger, in beta under `compact-2026-01-12`) travels in an assistant message as a `compaction` block, and that block accepts an ephemeral `cache_control` breakpoint.

```json
{
  "role": "assistant",
  "content": [
    {
      "type": "compaction",
      "content": "[summary text]",
      "cache_control": { "type": "ephemeral" }
    },
    {
      "type": "text",
      "text": "Based on our conversation..."
    }
  ]
}
```